**Capacity planning question: when our load test hits Claude through the OpenAI client library instead of Anthropic's own SDK, which throttling numbers should I plan around?**

Plan around Anthropic's standard rate limits for the `/v1/messages` endpoint. Claude's OpenAI SDK compatibility layer is the feature that lets an official OpenAI SDK call the Claude API once its base URL is set to `https://api.anthropic.com/v1/`. Your code calls Chat Completions, but the limits that govern those requests are the ones Anthropic defines for `/v1/messages`, so those are the figures to look up. If your test reads response headers, `retry-after`, `x-ratelimit-remaining-requests` and `x-ratelimit-remaining-tokens` are fully supported. Keep in mind that the layer is meant mainly for testing and comparing models, and is not considered production-ready for most use cases.